Context retention keeps a conversation with a deployed Claude support chatbot intact across an interruption. When a user navigates away and later returns, the service still maintains the context of what was being discussed. This matters for continuity, since the exchange can carry on from where it stood. It is one of the characteristics the chatbot's HTTP service could have, together with caching and Server-Sent Events (SSE).